Programmatic tool calling follow-ups on the Claude API have two parts. In this feature, code running in the `code_execution` tool calls the developer's client tools. The follow-up request includes the usual user message made only of `tool_result` blocks, and it also passes back the `id` from the response's `container` field. The `code_execution` block's own result arrives once the code completes, which can take more than one round of tool results.